**Finding the values for a Claude Tag trust policy**

An IAM role that Claude signs in to needs an issuer, an audience and a subject prefix in its setup, and you collect them before the role exists. Open **Cloud roles** in the Claude Tag admin settings, click **Connect an AWS role**, copy those three values, then press **Cancel**; connecting comes after the role is built in AWS. Your organization ID appears as **Tenant ID for tokens**, and the ready-made `StringLike` value (the prefix followed by `*`) appears as **StringLike sub**. All of these rows are on the card titled **Set the role's trust policy to accept these values**.